Planning a trial of an AI assistant for her finance department, a controller drafts a test using made-up spreadsheets. A colleague objects that invented files will show whether the tool is clever but not whether it helps with actual work.

Thomson Reuters came down on the colleague's side when it piloted Cowork, Anthropic's product that lets Claude complete tasks autonomously on a user's files. CTO Joel Hron told Anthropic in a Q&A that from the start the company connected Cowork to real systems like Microsoft 365, so teams could work against live documents and spreadsheets instead of sandbox examples. He explained the reasoning this way: "For us, the question was not whether it was interesting. It was whether it delivered value under real conditions."